# The conditions a Claude Code launcher runs under

A script set as `CLAUDE_CODE_PROCESS_WRAPPER` (Claude Code v2.1.208 or later, ignored on Windows) runs before processes such as the background service and agent view sessions, then hands over with `exec "$@"`. Four conditions differ from running the script by hand in a terminal, and each one leads to a rule.

| Condition | Rule for the script |
|---|---|
| A background session can pass through the launcher three times in series before its first output. | Reach `exec` within about three seconds on every run. |
| Claude Code wraps each nested self-spawn as well. | Tolerate being called from inside yourself. |
| `PATH` may be missing directories that a shell profile would add. | Use absolute paths for other programs. |
| Output may be read by Claude Code's crash reporting or by another program. | Print nothing to the terminal or standard output before Claude Code starts. |

The time limit shapes authentication most. A single sign-on exchange is slow work, so perform it lazily or serve it from a cache, and put a separate time limit on any step that waits for the network.

Nesting matters whenever the launcher takes an exclusive resource. An inner run meets a resource that the outer run already acquired, so the script must recognize that it is the holder.

A banner or progress message causes two kinds of trouble. Should the session die before it initializes, the text printed before `exec` is reported as the cause of the crash. Text on standard output also flows to whatever consumes Claude Code's output, including a script that parses the results of `claude -p`.